Is a 240% ROI good or bad? Tomasz, a demand-generation lead at a B2B software firm, knows it depends on his targets, and Claude needs that same information before it can recommend budget moves that make sense.

When asking Claude for campaign budget recommendations, Tomasz should put business context in the prompt: current and target metrics plus industry benchmarks. For example:

```
Context: Our target ROI is 300%+. Enterprise customers have 3x higher
LTV than SMB. Industry benchmark is 200-250% ROI. I can shift up to
30% of budget based on performance.
```

Here ROI is return on investment, LTV is customer lifetime value, and SMB means small and medium businesses. With these four details, Claude has a goal to measure against, an outside comparison, the relative worth of each segment, and a ceiling on how much money can move.